**We set up our EFS bucket with an older Terraform file. Can I drop the new file into the same folder to upgrade, then tidy the policies by hand?**

Do neither. The Enterprise Frontier Safeguards (EFS) bucket setup file must not be applied in a directory where an older file was applied. Current role names contain a 20-character digest made from `organization_id`, `user_profile_id` and `bucket_name`. Check your Terraform outputs: if the names lack those characters, as `anthropic-efs-ingest` does, the apply would delete those roles and end Anthropic's access to that bucket. Leave the roles untouched and contact Anthropic.

Hand edits are ruled out as well. After an apply, don't alter the bucket configuration, the bucket policy, the KMS key's policy, the roles or their policies. The one permitted change is setting `review_expiry_days`, the expiry period for review files.